Olumide runs quality assurance for an agency that maintains several Unreal projects with Zoom meetings inside them. Testers keep reporting that something works in one project and acts differently in another, and nobody can say which combination of versions each report came from.

The Unreal Meeting SDK versioning reference in the partner-built Zoom plugin for Claude recommends keeping a version matrix with three dimensions: Unreal Engine version x wrapper version x Meeting SDK behavior. The wrapper is the Unreal package for the Zoom Meeting SDK.

In practice, every entry Olumide records names the engine release, the wrapper release, and the behavior seen with that pair. A project using the package that the reference observed would be logged under Unreal Engine `v5.4.3` and wrapper `v6.1.5.43366`. The matrix suits another warning in the same reference, which says that behavior assumptions should be verified per wrapper release.